Before writing any code, the developer of a museum's exhibit-research tool sketches five specialist agents to investigate the artists in an upcoming show. Each artist can be looked into separately, so splitting the work makes sense, but five agent definitions is more than a first version needs.

Claude Managed Agents (beta) offers multiagent sessions, in which a coordinator agent delegates to the agents listed in its roster. The recommended starting point is the smallest roster that is still useful: the agent itself. The developer defines one agent and gives it a `multiagent` block with `{"type": "self"}` as the only entry. In the Python SDK, the argument to `client.beta.agents.create` is:

```python
multiagent={"type": "multiagent_20261001",
            "subagents": {"type": "enabled", "predefined_agents": [{"type": "self"}]},
            "workflows": {"type": "enabled"}},
```

Cheaper worker agents come afterward, as a second step. Because workflows are on, the `system` prompt also says when to start a workflow run.